Quiz explanations on a trivia website are showing up under the wrong questions. The developer submitted all questions to Claude in one job and paired the first answer back with the first question sent, the second with the second, and so on. Results from the Message Batches API can come in any order, so position is not a safe way to match them. In the Anthropic C# SDK, each request in `BatchCreateParams.Requests` has a `CustomID` string, and each result item carries `item.CustomID` to identify the request it belongs to. He sets labels such as "question-42" at submission and matches on them when reading.

```csharp
// client is an AnthropicClient; batch has ended
await foreach (var item in client.Messages.Batches.ResultsStreaming(batch.ID))
{
    // look up the question by item.CustomID, not by arrival position
    Console.WriteLine(item.CustomID);
}
```